**Running commands without approving each one**

Marco, a freelance web developer, expects to sit at his keyboard clicking "yes" to every command an assistant wants to run. He also worries that turning off those approvals would let something drastic slip through, such as a push that overwrites his client's commits.

Claude Code's auto mode fits both concerns. Auto mode lets commands run without the user approving each one, and new terminal and VS Code sessions start in it, so Marco has nothing to switch on there. It already blocks dramatic actions like a production deploy or a force push over someone's work.

Auto mode relies on a classifier, which is a non-deterministic control: a judgment, not a fixed rule. For a project-specific restriction that must always hold, Marco would add a deny rule, which Claude Code applies itself.